**Reading citation ranges without an off-by-one error**

A Claude citation showing PDF pages 5 and 6 covers page 5 only. Likewise, two neighboring sentences in a plain text document can share the number 20: "The grass is green. " runs from 0 to 20, and "The sky is blue." runs from 20 to 36. No character is cited twice, because the Messages API treats end indices as exclusive. The rule applies to `end_page_number` in `page_location` citations and `end_char_index` in `char_location` citations, whose ranges begin at `start_page_number` and `start_char_index`.